**In-Meeting Apps: two operations on one path**

In-Meeting Apps is a tag in the Zoom Meetings API, as inventoried by the Zoom plugin for Claude in the anthropics/knowledge-work-plugins repository. It contains exactly two operations, and both share the path `/meetings/{meetingId}/open_apps`, where `{meetingId}` identifies the meeting. Only the HTTP method tells them apart: `POST` adds a meeting app and `DELETE` deletes one.

```
POST   /meetings/{meetingId}/open_apps   meetingAppAdd
DELETE /meetings/{meetingId}/open_apps   meetingAppDelete
```

The names on the right are the operation IDs, and the paths are relative to `https://api.zoom.us/v2`.